**Could someone show the full round trip, headers included? The last checkpoint we kept for Access Transparency says 1180 entries.**

Send that tree size as `from` to the Compliance API's consistency endpoint, which belongs to the transparency log (beta):

```bash
curl --fail-with-body -sS -G \
  "https://api.anthropic.com/v1/compliance/transparency_log/consistency" \
  --data-urlencode "from=1180" \
  -H "x-api-key: $ANTHROPIC_COMPLIANCE_ACCESS_KEY" \
  -H "anthropic-version: 2026-10-21"
```

The key and scope are the same ones you use for the Activity Feed. Three fields come back in the JSON. `type` is always `transparency_log_consistency_proof`. `hashes` is an array of base64 proof hashes in RFC 9162 order. `checkpoint` is a string holding the latest signed checkpoint, the one the proof extends to, and the current tree size is carried inside it. Endpoints and response shapes can change during the beta.